**Removing a skill version with AWS credentials**

AWS credentials authenticate a skill version deletion when the request is SigV4-signed. In curl, `--user` carries the access key ID and secret access key, `x-amz-security-token` carries the session token, and `--aws-sigv4` names the region and `aws-external-anthropic`. An `anthropic-workspace-id` header supplies the workspace ID:

```bash
curl https://aws-external-anthropic.$AWS_REGION.api.aws/v1/skills/$SKILL_ID/versions/$VERSION -X DELETE -H 'anthropic-version: 2026-10-21' --aws-sigv4 "aws:amz:$AWS_REGION:aws-external-anthropic" --user "$AWS_ACCESS_KEY_ID:$AWS_SECRET_ACCESS_KEY" -H "x-amz-security-token: $AWS_SESSION_TOKEN" -H "anthropic-workspace-id: $ANTHROPIC_AWS_WORKSPACE_ID"
```

This is the form that the Delete Skill Version call takes on Claude Platform on AWS.